An IT manager at an architecture firm wants a live feed of what staff do in Claude Cowork. Some people work locally on their laptops, others use the browser or a phone, and the installed desktop apps are a mix of old and new releases. He needs to know who would be covered.

The feature he wants is OpenTelemetry monitoring for Claude Cowork, offered on Team and Enterprise plans. Its coverage includes local desktop sessions and sessions that run in the cloud, whether on desktop, web, or mobile. The two kinds have different minimum versions:

- Cloud sessions require Claude Desktop 1.22209.3 or later.
- Local desktop sessions require Claude Desktop 1.1.4173 or later.

A laptop on a release between those two numbers meets the local requirement but not the cloud one, so he updates the fleet to at least 1.22209.3.